**I just edited a policy on our Claude apps gateway. Do developers have to restart Claude Code to pick it up?**

It depends on the change. For sessions signed in to the gateway through `/login`, the Claude Code CLI applies the gateway policy at the managed settings tier when it starts. While running, it polls hourly and applies changes on each poll, so an open session picks up edits without a restart, though not instantly. The exception is the set of changes that apply only at the next launch. Those wait until the developer starts Claude Code again.